A developer of a code-grading tool for a bootcamp has one server where an agent runs student submissions. For convenience he plans to export his Claude API key on that server, so he can launch sessions and check the queue from the same terminal.

With self-hosted sandboxes, a beta feature of Claude Managed Agents, the key should stay off that server. The server is the worker host, the machine where a worker process executes the agent's tool calls, and those tool calls could read a key left there.

The setup uses two machines and two credentials on the Claude API:

- **His own machine** holds the Claude API key in `ANTHROPIC_API_KEY`. With the `ant` CLI or an SDK installed there, he creates sessions and reads queue stats.
- **The worker host** holds an environment key in `ANTHROPIC_ENVIRONMENT_KEY`, which authenticates the worker to its queue.